A survey platform labels free-text answers with Claude Haiku 5.5, and its developer wants less deliberation per label and more of the output allowance left for the reply.

Thinking is on by default for Claude Haiku 5.5, and those tokens count toward `max_tokens`. There are two ways to reduce it. The developer can lower effort, the parameter that controls token spending, or send `thinking: {"type": "disabled"}` while effort is `high` or below.

```python
# Python SDK
client = anthropic.Anthropic()

response = client.messages.create(
    model="claude-haiku-5-5",
    max_tokens=4096,
    thinking={"type": "disabled"},
    messages=[{"role": "user", "content": "Label the sentiment: 'Checkout was slow.'"}],
    output_config={"effort": "low"},
)
```

The same request at `xhigh` or `max` fails with a 400 error. Those two levels need adaptive thinking, which the developer gets by leaving out the `thinking` field (`Thinking` in C# and Go) or by sending `thinking: {"type": "adaptive"}`.